"Phone API Service Pattern (Migration-Safe)" is an example file in the phone skill of the Zoom plugin, a Claude plugin for planning, building and debugging Zoom integrations. The plugin sits in the `partner-built` folder of Anthropic's knowledge-work-plugins repository on GitHub. The example sets three goals for a service that calls the Zoom Phone API. OAuth token usage is isolated to server code, the current call history/call element model is supported, and compatibility with old payload fields is kept while a migration is under way.